**Reading an artifact's kind from Claude API metadata**

A value such as `application/vnd.ant.code`, styled like a MIME type, is how the Claude API labels the kind of an artifact in its compliance metadata. The label is not always present, because null is also an allowed value. Clients find it in the response of `GET /v1/compliance/apps/artifacts/{artifact_version_id}` (Get artifact metadata), in the field named `artifact_type`.